**Mixed casing in a Ruby raw-schema request to Claude**

A reviewer reading a Ruby structured outputs call may notice one camelCase key among snake_case ones. The mix is correct. Structured outputs make Claude's reply follow a JSON schema, and the request has two vocabularies: the parameters of the Claude Ruby SDK and the keywords of JSON Schema. SDK parameters such as `max_tokens` and `output_config` use underscores. Within the schema hash, JSON Schema's own spelling applies.

```ruby
max_tokens: 1024,
output_config: {
  format: {
    type: "json_schema",
    schema: {
      type: "object",
      properties: { email: { type: "string" } },
      required: ["email"],
      additionalProperties: false
    }
  }
}
```

The camelCase key is therefore written `additionalProperties: false`.